`identity_token_provider` is the Anthropic Python SDK option that makes the SDK run the Workload Identity Federation token exchange and refresh loop, turning a workload's identity token into Claude API access tokens. The equivalents are `identityTokenProvider` in TypeScript, `identityProvider` in PHP, `IdentityTokenProvider` in C#, `option.WithFederationTokenProvider()` in Go, `IdentityTokenConfig` in Java, and `.identity_token()` in Rust. Where the option takes a token provider, a Google Cloud workload passes one that returns a fresh identity token from the metadata server.